**Q: I ran the "Agents that remember" bootstrap script twice by accident. I assume it won't have made a duplicate agent. Correct?**

Correct. The "Agents that remember" workshop from Code with Claude 2026 describes `scripts/bootstrap.sh` as idempotent. On a re-run, the script skips downloading the preview `ant` CLI if `./ant` already exists, and it reuses the agent and the environment by name. One thing does accumulate: new history sessions are added each time, so a second run leaves additional seeded historical sessions in your workspace. Should the script fail, the underlying commands are in `scripts/bootstrap.sh`, and the workshop's advice is to run them one at a time.